Operational instructions at Mei's company drift out of date, and as the technical writer embedded with the infrastructure group, she wants changes to them to travel the same route as code changes. Her question is whether a tool exists for working on runbooks, the step-by-step operating procedures engineers follow, through pull requests.

The Docsworth plugin for Claude Code includes skills for this. Its Claude marketplace listing says the plugin offers "skills to draft, update and verify runbooks through PRs," where PRs means pull requests. Three jobs are covered: writing a new runbook, revising an existing one, and verifying one, all by way of PRs.

These skills sit alongside Docsworth's MCP server, which the listing says cites only canonical pages inside their review SLA. Docsworth describes the whole package as team-owned, verified engineering knowledge for Claude Code.